**Auto-approve Bash once it's sandboxed?**

Python Agent SDK, sandbox enabled. I want Bash commands approved automatically. Which flag does that, and what's its default?

**Answer:** The key is `autoAllowBashIfSandboxed` in `SandboxSettings`, the dict that configures command sandboxing. It auto-approves Bash commands when the sandbox is enabled. The default is `False`, so turning on the sandbox alone doesn't give you auto-approval. That `False` default requires Python SDK v0.2.182 or later, so check your installed version before relying on it, or state the value explicitly in your settings.

```python
from claude_agent_sdk import ClaudeAgentOptions

options = ClaudeAgentOptions(
    sandbox={
        "enabled": True,
        "autoAllowBashIfSandboxed": True,
    }
)
```